The maintainer of an open-source mapping library lets Claude test several packages in background threads. When a test runner crashes, the exception lands only in his logs, and Claude's tool call never gets a final answer.

Anthropic's async tool loop tutorial, which runs slow tools in the background over the Claude Messages API, reports such a crash as a final result. The `tool_result` block has the original `tool_use_id`, `"status": "failed"`, and content giving the package name, the error type, and the error message. In Python, `future` is the call's finished `concurrent.futures` future and `results` is the list being collected:

```python
error = future.exception()
if error is not None:
    results.append(
        {
            "type": "tool_result",
            "tool_use_id": tool_use_id,
            "content": f"{package}: {type(error).__name__}: {error}",
            "status": "failed",
        }
    )
```

For a stopped run of the api package, that format yields "api: RuntimeError: The test run was stopped."